**I teach, and colleagues keep saying that AI means we have to design everything around catching cheaters. What did Jeff Rubin at Syracuse say about that?**

He disagreed with building teaching around cheaters. Rubin, Syracuse University's Senior Vice President and Chief Digital Officer, said in Anthropic's customer Q&A that cheating is not new and has been around as long as education. He did not think teachers should teach to the group that wants to cheat. His position was this: "We should teach to the students who want to learn." For those students, in Rubin's view, AI means that they can learn even more, and learn it faster.